The evaluation harness in Anthropic's production-ready agent stack runs every task through the agent, grades the results and reports a score. It can also gate each release and score the agent in shadow mode, in which the agent runs alongside the human process without making real decisions. A related component, the agent release CI/CD pipeline, runs newly tagged versions of the agent against regression eval sets before release and promotes only agents that pass the thresholds the team is comfortable with. Anthropic describes both in "Don't let infrastructure slow down your agent build."